**How many `result` messages a `query()` call produces**

The `result` message normally appears once, at the end of a Claude Agent SDK `query()` call. Two cases produce more. In streaming input mode, where one call carries multiple user turns, each turn emits its own `result` message. In single message input mode, background work that is still running after the final turn, such as a background command or a subagent, can add a further `result` message. This holds for the TypeScript and Python SDKs.